**Q: Compliance API user list: what goes in the URL, the org name?**

No, the URL takes the organization's UUID. The Claude Compliance API endpoint `GET /v1/compliance/organizations/{org_uuid}/users`, which lists an organization's current members, has exactly one path parameter. It is called `org_uuid`, and it is a string holding the organization UUID.

In a shell, you can keep the UUID in a variable and place it between `organizations/` and `/users`:

```bash
curl https://api.anthropic.com/v1/compliance/organizations/$ORG_UUID/users \
    -H 'anthropic-version: 2026-10-21' \
    -H "Authorization: Bearer $ANTHROPIC_COMPLIANCE_API_KEY"
```

The endpoint's other two parameters, `limit` and `page`, are optional query parameters and are not part of the path.